**Writing a runbook for organization webhooks. How does a temporarily unusable encryption key differ from a deleted one?**

A temporary outage loses events, while deletion can't be recovered from. Both cases concern the customer-managed encryption key on your default workspace, in the organization webhooks beta on the Claude API.

**Temporarily unusable:** Anthropic drops the events that it can't deliver and never sends them later. The endpoints stay enabled, and deliveries resume once Anthropic can use the key. Then catch up on missed events: check that each endpoint's `state` is `enabled`, and review the profiles, keys, or buckets behind the events you use.

**Deleted in your key management service (KMS):** the delivery failures and the request failures all become permanent, and you can't create another endpoint.